**Update Deployment URL on Claude Platform on AWS**

*What URL do I hit to edit a Managed Agents deployment on AWS? And where does the region go?*

The region is part of the hostname. On Claude Platform on AWS, the beta Update Deployment endpoint is a POST to:

```
https://aws-external-anthropic.$AWS_REGION.api.aws/v1/deployments/$DEPLOYMENT_ID
```

`$AWS_REGION` sits between `aws-external-anthropic` and `api.aws`. `$DEPLOYMENT_ID` is the unique identifier of the deployment, the configured agent instance that you want to change; an ID looks like `depl_011CZkZcDH3vPqd7xnEfwTai`. The path after the host, `/v1/deployments/{deployment_id}`, matches the one used on the direct Claude API at `api.anthropic.com`. Send `anthropic-beta: managed-agents-2026-04-01` with the request and sign it with AWS SigV4.